A property management tool stores inspection reports with Anthropic so Claude can answer questions about them. The developer is adding a Remove button and wonders whether he can offer Undo, and whether reports disappear on their own if nobody presses it.

With the Files API on Claude Platform, a file persists until it is deleted with `DELETE /v1/files/{file_id}` or reaches its `expires_at`, the expiration timestamp that can be set at upload. Deletion is final, since deleted files cannot be recovered. An Undo feature would have to upload a copy he kept himself.

Removal is also not instantaneous everywhere. The file becomes inaccessible through the API shortly after deletion, but it may persist in active Messages API calls and their associated tool uses. Files that users delete are deleted in accordance with Anthropic's data retention policy.